**Q: What should I have ready before starting the parameter strategy exercise in the bio-research plugin?**

Prepare four things. The Parameter Fixation Strategy skill in Anthropic's bio-research plugin begins Phase 1, the Parameter Inventory, by asking the scientist to provide:

1. The current project description.
2. A list of what you think is fixed versus floating.
3. Your lab's core expertise.
4. What aspect excites you most.

For the second item, the skill defines a fixed parameter as a project choice that must stay and a floating one as a choice that could change. Its Phase 1 inventory covers system, question, tool/method, application, timeline and resources, so those are the categories to sort.